After renaming a few folders, Lerato, a data analyst, wonders whether the skill she wrote for her Claude Code plugin still hangs together. She isn't sure what the bare minimum of a valid skill is.

The validation checklist in plugin-dev's skill-development skill opens with four structure checks. First, a SKILL.md file must exist and carry valid YAML frontmatter, the metadata block at the top of the file. Second, that frontmatter needs both a `name` field and a `description` field. Third, the Markdown body below it has to be present and substantial. Fourth, every file that SKILL.md refers to must actually exist.

For Lerato the last check matters most. If SKILL.md points to `references/patterns.md` but she moved that file during the renaming, the reference is broken. She opens each path named in the body and confirms that the file is there.